A computational biologist at a drug discovery company finds that the public study he wants is an umbrella entry bundling several smaller studies. He wonders whether he must look up each part separately and download them one at a time.

GEO calls such an entry a SuperSeries, a series that contains multiple SubSeries. The `sra_geo_fetch.py` tool in the nextflow-development skill, part of the bio-research plugin in anthropics/knowledge-work-plugins, handles these automatically in three steps. It detects that the GEO ID is a SuperSeries, finds the BioProject accession linked to it, and fetches all SRA runs from that BioProject.

He therefore passes the SuperSeries ID as he would any other GEO ID. With the SuperSeries GSE110004, for example:

```bash
python scripts/sra_geo_fetch.py download GSE110004 -o ./fastq -i
```

The `-i` flag lets him choose a sample group interactively, which the skill recommends when a study has multiple data types.